A ticket-resale marketplace has services written in several languages, all calling the Claude API. When a call fails, each service catches the exception and logs its message, but nobody can tell support which exact request went wrong.

The identifier is already on the caught error. When the Claude API returns an error response, the SDK error object carries the request ID, the unique value that identifies one request. Only the name differs by SDK language:

| SDK | Where to read it on the error |
| --- | --- |
| Python, Ruby | `request_id` |
| TypeScript | `requestID` |
| C#, Go | `RequestID` |
| Java | `requestId()` |
| PHP | `getRequestID()` |
| Rust | `request_id()` |

Each service can add that value to its error log line. A developer who then contacts support about the failed request includes the logged ID to help resolve the issue quickly.